**Q: Since Anthropic operates Claude Platform on AWS, I figured PrivateLink was off the table. True?**

That's mistaken. Claude Platform on AWS supports AWS PrivateLink, which you can use to connect your VPC (virtual private cloud) to the Claude Platform on AWS endpoint. The service's base URL has the form `aws-external-anthropic.{region}.api.aws`.

PrivateLink concerns the connection between your VPC and the endpoint. The operating model stays as it is: Anthropic runs Claude Platform on AWS and is the data processor for inference inputs and outputs, while AWS supplies authentication, IAM-based access control and AWS Marketplace billing integration.